**Making an uploaded file visible to Claude's code sandbox**

For Claude to run code against a file you uploaded, Anthropic's cost optimization cookbook (August 9, 2026) put three pieces in one Python `client.messages.create` call. These were the beta header `files-api-2025-04-14`, the code execution tool definition, and a block beside the text question carrying the file's ID. That last block has the type `container_upload`.

```python
uploaded = client.beta.files.upload(file=(filename, file_bytes, "text/csv"))
content = [
    {"type": "container_upload", "file_id": uploaded.id},
    {"type": "text",
     "text": "What was the total paid_usd on collision claims with a 2024 loss_date?"},
]
r = client.messages.create(
    model=MODEL,  # your model ID
    max_tokens=2048,
    extra_headers={"anthropic-beta": "files-api-2025-04-14"},
    tools=[{"type": "code_execution_20260120", "name": "code_execution"}],
    messages=[{"role": "user", "content": content}],
)
```